**Questions from an editorial team about Anthropic's text watermark**

An editorial team that drafts articles with the Claude API may have these questions about Anthropic's text watermark, which is carried by text that supported Claude models generate.

**Does every Claude response on every platform have it?**
Coverage is limited to supported models and platforms. The list is in Anthropic's support article "How Claude marks AI-generated content," and Anthropic's post "How Claude's text watermark works" supplies the background.

**Will our drafts read worse?**
No. A watermarked draft from a supported model means the same thing, reads as easily, and has the same quality as it would otherwise. Meaning, quality, and readability are all unaffected.

**Could invisible characters end up in our publishing system?**
The watermark puts none there. It is not made of hidden characters, so an editor who pastes a draft into another tool is not carrying along concealed symbols from the watermark.

**Does it make responses longer?**
It does not. The watermark adds zero tokens to the output, so there is no appended tag or marker for a word-count tool or a length check to allow for.

**Does the mark say who requested the text?**
The watermark holds no information about the developer who made the request or about that developer's organization. Neither the team's name nor its company's identity is encoded in it.

**Is there anything that can leave a draft unmarked?**
Yes. On Claude Opus 4.6, Claude Sonnet 4.6, Claude Opus 4.5, Claude Sonnet 4.5, Claude Haiku 4.5, and Claude Opus 3 (model access on request), a non-default value for the sampling parameter `temperature`, `top_p`, or `top_k` means the output might lack the watermark.